Network egress controls decide which outside hosts a self-hosted Claude Managed Agents sandbox (beta) can contact. The sandbox's network access comes from your own VPC and firewall rules. If those rules place no limit on outbound traffic, a compromised tool execution can reach arbitrary external hosts. Configure them so that traffic leaves only for the endpoints your tools require.